# How to turn on Claude Code agent teams and start your first one

An agent team lets several Claude Code instances work together under one lead session. The feature is experimental and off by default, with known limitations around resuming sessions, coordinating tasks and shutting down.

**1. Set the environment variable.** Give `CLAUDE_CODE_EXPERIMENTAL_AGENT_TEAMS` the value `1`. You can set it in your shell environment, or add it to settings.json:

```json
{
  "env": {
    "CLAUDE_CODE_EXPERIMENTAL_AGENT_TEAMS": "1"
  }
}
```

**2. Describe the task and the teammates.** In an interactive session, write in natural language what you want done and who should do it. For example:

```text
I'm designing a CLI tool that helps developers track TODO comments across
their codebase. Spawn three teammates to explore this from different angles:
one on UX, one on technical architecture, one playing devil's advocate.
```

The prompt works well because none of the three roles has to wait on another.

**3. Let the lead coordinate.** Claude fills in a shared task list if the session has the Task tools, spawns a teammate for each perspective, has them explore the problem, and synthesizes their findings at the end.

**4. Don't treat the agent panel as proof.** Claude Code sometimes handles a request with subagents, the workers that report results back to the main agent, and creates no team. Subagents are listed in the same agent panel, below the prompt input, as teammates are, so rows in the panel do not show on their own that a team exists. If you got subagents, repeat the request and say explicitly that you want an agent team.